**Q: I'm trying to share a skill with our marketing group in Claude. The group definitely exists, but it isn't among the choices. Do I need to type it differently?**

The fix is a setting that an organization owner controls. For a group to appear when you share a skill, it needs its "Share resources with this group" visibility setting turned on by an owner. Contact your organization owner and ask them to turn it on for the marketing group.

Sharing a skill with a group is available on Enterprise plans only, and it also requires the organization's Share with groups toggle, which is off by default.